The maintainer of an open-source template wants newcomers to state their language, testing tool, build pipeline and extras in one go, then receive settings that fit together.

The "Multiple Configuration Questions" pattern (Pattern 2) covers this. It appears in the interactive-commands reference of the command-development skill, part of the plugin-dev plugin in anthropics/claude-plugins-official. A Claude Code command puts several questions in one call to AskUserQuestion, a tool that accepts 1-4 questions per call, and then processes all answers together to generate a cohesive configuration.

The example uses four questions, with the headers "Language", "Testing", "CI/CD" and "Features". It mixes question types in the same call, and only the last allows multiple selections:

```markdown
**Question 4:**
- question: "Which features do you need?"
- header: "Features"
- multiSelect: true
- options: Linting, Type checking, Code coverage, Security scanning
```